`allowedWorkspaceFolders` supplies the candidates when Claude Desktop 20.24353.0 or later on third-party (3P) needs a place for the files that users add to a project. This applies when the list leaves out `~/Claude/Projects`, in which case the app uses a listed folder in the user's home folder. The app skips some listed folders, such as code repositories and Dropbox folders. If the list has no folder that the app can use, users can't add files to projects.